# Glossary: the files and names behind Anthropic profiles

These terms describe how the Claude SDK and the `ant` CLI store settings, including those for Workload Identity Federation (WIF), which exchanges an identity provider's JWT for a short-lived Anthropic token.

**Profile.** A named configuration file. The name comes from the file name, so `configs/production.json` holds the profile called `production`.

**Configuration directory (`<config_dir>`).** The folder that contains profiles. `$ANTHROPIC_CONFIG_DIR` decides its location when set. Without that variable, Linux and macOS use `~/.config/anthropic`, and Windows uses `%APPDATA%\Anthropic`.

**Config file.** `<config_dir>/configs/<profile>.json`. It contains `version`, the `authentication` block, `organization_id`, `workspace_id`, and `base_url`. None of this is secret, so the file can go into source control or a container image.

**Credentials file.** `<config_dir>/credentials/<profile>.json`. It contains `version`, the cached `access_token`, `expires_at`, and, after an interactive sign-in, `refresh_token`. The file is secret, and the SDK creates it with mode `0600`.

**`version`.** A top-level string in `major.minor` form, for example `"1.0"`, that appears in both files. The SDK fills it in. A config written by hand may skip it, and the SDK then reads the file as the current version.

**`active_config`.** A one-line file at `<config_dir>/active_config` that names a profile. The command `ant profile activate production` writes it. `ant auth login` also writes it, in two cases: when the login names a profile, and when the file does not exist yet.

**Active profile.** The profile name that results from three checks in sequence. `$ANTHROPIC_PROFILE` comes first, the contents of `active_config` come second, and the literal name `default` is the final fallback.